**I inherited a helper that deletes thinking blocks from history "to save context" before each Claude API call. We run a pre-4.5 Opus model. Is it doing anything useful?**

For saving context, no. Opus models earlier than Claude Opus 4.5 are among those that strip previous thinking blocks, and the Claude API removes them automatically when you pass them back. Each turn's thinking is billed once as output tokens when generated and isn't carried forward as input, which preserves token capacity for conversation content.

One caution if you use tools: return the thinking block together with the corresponding tool results. Make sure the helper doesn't delete it at that step.